**Budgeting disk space for a textile mill's pattern agent**

A fabric-design team attaches large scans to each session, and its agent unpacks them, makes intermediate versions and writes finished repeats. The engineer enabling file copying for self-hosted Claude Managed Agents on Kubernetes plans to size storage by the scans alone.

That estimate covers one of three things. The setting `sandbox.workspace.size`, in each environment's sandbox values file, has to be high enough to hold all of these together:

- the session's attached files, which appear read-only under `/mnt/session/uploads`
- its outputs, written under `/mnt/session/outputs`
- its working directory

The size is set in the same file where `sandbox.files.enabled` becomes `true`, and a `helm upgrade` of the sandbox chart for that environment follows. Copying is part of the Files API, in preview on self-hosted servers, and sessions that already have a sandbox don't receive it.